**Q: skill-creator evals: all runs finished. What happens next, in order?**

Step 4 of the eval workflow begins. In the skill-creator skill from Anthropic's claude-plugins-official repository, this step is titled "Grade, aggregate, and launch the viewer", and it starts once all the test runs are done. Claude works through five parts in sequence. First it grades each run against its assertions, the quantitative checks drafted for the test case. Second, it aggregates the results into a benchmark. Third comes an analyst pass over the benchmark data. Fourth, Claude launches the viewer with both the qualitative outputs and the quantitative data. Fifth, it tells the user where to review the results.